**Want ZDR on Bedrock. Start with Link account in the Anthropic portal?**

Start from AWS. For zero data retention (ZDR) or Enterprise Frontier Safeguards (EFS) on Amazon Bedrock, the standard linking steps in Anthropic's Verification Portal are the wrong route, and the link has to be initiated on the AWS side.

The procedure depends on your goal. EFS on Amazon Bedrock has its own setup process, and so does ZDR for your end customers. If the ZDR is for your company's own use, ask your Anthropic account team how to start.